**Team conventions: Claude betas in our Go, Java and Rust services**

These rules cover services that reach experimental (beta) Claude API features through the Claude client SDKs.

**Rule 1: enter through the beta namespace.** Use `client.Beta` in Go and `client.beta()` in Java and Rust. Code that uses an SDK does not set the `anthropic-beta` header itself. It passes beta names, and the SDK sends the header. Names go in `Betas` in Go, through `.addBeta()` in Java, and through `.add_beta()` in Rust.

**Rule 2: write multiple betas in the language's own form.** With `feature1` and `feature2` as placeholders:

```go
Betas: []anthropic.AnthropicBeta{"feature1", "feature2"}
```

```java
.addBeta("feature1").addBeta("feature2")
```

```rust
.betas(["feature1", "feature2"])
```

**Rule 3: leave endpoint-specific headers to the SDK.** Some beta APIs need a particular header on every request. Claude Managed Agents calls to `/v1/agents`, `/v1/sessions` and `/v1/environments` need `managed-agents-2026-04-01`, and MCP tunnels calls to `/v1/tunnels` need `mcp-tunnels-2026-06-22`. The beta namespace adds them automatically. Only scripts that make raw HTTP requests add them by hand.

**Rule 4: no blanket agent header in raw HTTP helpers.** On the Claude API, `/v1/memory_stores` and its sub-resources require `agent-memory-2026-07-22` on every request, and there it takes the place of `managed-agents-2026-04-01`. A helper that stamps `managed-agents-2026-04-01` on all traffic and then appends the memory header sends both, and the request fails with a `400` error. The SDK avoids this because it selects the right header for each endpoint, which is one reason we prefer it to raw HTTP.